**Q: What does pinning a background session in Claude Code actually do?**

You pin a session by pressing `Ctrl+T` in `claude agents`, the view of your background sessions. Claude Code 2.1.147 (May 21, 2026) gave pinned background sessions three behaviors:

- They stayed alive when idle.
- They were restarted in place to apply Claude Code updates.
- They were shed under memory pressure only after non-pinned sessions.

The third point is an ordering and not a guarantee: a pinned session can still be shed when memory runs short, but non-pinned sessions go first. Expect a pinned session to restart when an update is applied.